**Three changes a v0.x user notices after upgrading**

No longer setting `mode` by hand, configuring through two unified inputs named `prompt` and `claude_args`, and working in closer integration with the Claude Code CLI: these are the three gains that the v0.x to v1.0 migration guide of Claude Code Action singles out. The guide's labels for them, in the same order, are "Automatic Mode Detection", "Simplified Configuration" and "Better SDK Alignment", all listed under its heading of key improvements in v1.0.